**Cost and build time: Claude compared with traditional ML and human review**

Content moderation with Claude can bring a sophisticated system into operation in significantly less time, and at a much lower cost, than the established alternatives. Traditional machine learning (ML) methods call for significant engineering resources, ML expertise and infrastructure spending. Human moderation systems are more expensive still. Wanting a cost-effective and rapid implementation is therefore one key indicator for choosing a large language model such as Claude to moderate user-generated content.